Sharing a backtest run as a public interactive report is possible for any run made with one Claude marketplace plugin. That plugin also exports a trading strategy to Pine Script, scans the crypto market and sets alerts, all from within Claude. It is called TextToQuant, and its main job is backtesting strategies written in plain English on real market data.